**Two situations where the simulator view isn't offered**

Using a third-party provider rules the feature out, and so does belonging to an Enterprise organization with a HIPAA configuration turned on. If either describes your setup, Claude running an iOS app won't bring up the live device view, because it isn't available to you. The feature in question is the iOS Simulator pane of Claude Code Desktop, a macOS public beta otherwise offered on Pro, Max, Ultra, Team and Enterprise plans.